**`agentRuntimeId` and `logRetentionDays`**

`agentRuntimeId` and `logRetentionDays` are the log-related CDK context variables, or deploy-time settings, in the archived anthropics/riv2025-long-horizon-coding-agent-demo repository. `agentRuntimeId` is used for log group naming, and its default is the placeholder `YOUR_AGENT_RUNTIME_ID`. The CloudWatch log group's name has this form:

```
/aws/bedrock-agentcore/runtimes/<YOUR_RUNTIME_ID>-DEFAULT
```

`logRetentionDays` controls CloudWatch retention and defaults to `7`.